The grader in Outcomes, a beta feature of Claude Managed Agents, is the agent that checks a writer agent's artifact against your rubric. It opens with a fresh context window that holds nothing except the rubric and the artifact. The platform does not let the grade-and-revise loop continue until the grader has produced a verdict on every criterion. A single prompt, however well written, cannot provide that kind of separation between producing work and checking it.